**Will switching to the tool runner fix async tools?**

*I figured the SDK tool runner handles every kind of tool on the Claude API, so I planned to move our async tools onto it. Anything I'm missing?*

That plan won't work, because the tool runner doesn't support async tools. The basic hand-written loop doesn't support them either. That loop keeps calling the Messages API while `stop_reason` is `tool_use`, and it ends at the first response with any other stop reason. An async tool call can still be running at that moment. For example, a response can stop with `end_turn`, the stop reason for natural completion, while a call is unfinished, and you then send the call's result when it's ready.

Async tools need a dedicated async tool loop, built to support them.